A bakery owner who builds her own ordering site with an AI app builder cares about two things: whether the result looks good, and how much she has to supervise. Fabian Hedin, co-founder of Lovable, addressed both after Lovable tested Claude Opus 4.6 in early access. In Anthropic's February 9, 2026 article he said, "Claude Opus 4.6 is an uplift in design quality." He added that the model is more autonomous and called that core to Lovable's values. His reason was that "people should be creating things that matter, not micromanaging AI." These are Hedin's assessments; Lovable's testing included design benchmarks, complex task evals, and engineers building apps with the model.